**Did I actually run out of quota?**

A usage-limit error in Claude Code usually signals that an account or plan quota is used up, but three messages are exceptions. When the server throttles requests independently of your plan quota, you see `Server is temporarily limiting requests`. When an entitlement check fails, with no quota exhausted, the text is `Usage credits required for 1M context`. When a usage-credits consent prompt closes with no answer, regardless of quota status, the message says `The prompt to confirm went unanswered`.